**Search and Analytics Tools in the Trellis Plugin, Compared**

The Trellis plugin for Claude, a marketplace plugin for trial court litigators, lists 24 tools. Three are general and unprefixed: `get_server_instructions`, `list_skills` and `get_skill`. The other 21 are split between two groups that are identified by a prefix on the tool name.

| | Search group | Analytics group |
|---|---|---|
| Prefix | `Search-` | `Analytics-` |
| Tools listed | 16 | 5 |
| Instructions tool | `Search-get_server_instructions` | `Analytics-get_server_instructions` |

Half of the Search group concerns court records. Cases have three tools: `Search-search_cases`, `Search-get_case` and `Search-get_case_complaints`. Documents have two, `Search-search_documents` and `Search-get_document`. Rulings also have two, `Search-search_rulings` and `Search-get_ruling`. Verdicts have one Search tool, `Search-search_verdicts`.

The Analytics group is much smaller. Apart from its instructions tool, it holds `Analytics-get_judge_analytics` for judges, `Analytics-get_lawfirm_analytics` for law firms, `Analytics-get_verdict_stats` for verdict statistics, and `Analytics-get_verdict_stats_by_attorney` for verdict statistics broken down by attorney.

The naming patterns differ as well. Search tools mix two verbs, `search_` and `get_`, and cases, documents and rulings each have a tool of both kinds. Every Analytics tool uses `get_`. Verdicts show the division between the groups: the tool for searching them carries the `Search-` prefix, while the two tools for statistics about them carry the `Analytics-` prefix.